**What is the anthropics/claude-cookbooks repo actually for?**

The GitHub repository anthropics/claude-cookbooks holds the Claude Cookbooks, a set of code and guides designed to help developers build with Claude. Its main offering is copy-able code snippets: you find an example that matches what you are building and integrate the code into your own project. So if you were expecting only reading material, note that the Claude Cookbooks pair written guides with code that is meant to be lifted out and reused in a developer's own work.